Dreaming in Claude Managed Agents, the scheduled process that reviews agent sessions and memory stores, surfaces patterns that a single agent can't see on its own, according to Anthropic. These include recurring mistakes, workflows that agents converge on, and preferences shared across a team. Dreaming also restructures memory so that it stays high-signal as it evolves. Anthropic describes this as especially useful for long-running work and for multiagent orchestration, in which a lead agent delegates to specialists.